A sailing school's practice app wants a bare letter from `claude-opus-5-6`, but replies to its questions have been arriving with explanations attached. Seeding the reply with a final `assistant` message, a prefill, isn't possible, because this model returns a 400 error for it.

The Messages API request instead carries just the `user` question and a `system` prompt. In Python:

```python
message = anthropic.Anthropic().messages.create(
    model="claude-opus-5-6",
    max_tokens=1024,
    system="Answer with only the letter of the correct option. Work it out in your thinking first. The reply is plain text with no Markdown and holds nothing but the answer.",
    messages=[{"role": "user", "content": "Which side is port? (A) Left, (B) Right, (C) Rear"}],
)
```

Thinking, on by default for this model, gives the reasoning somewhere to go other than the reply. It counts toward `max_tokens`, which explains `1024`. The instruction is no guarantee, so the app still checks the letter.